`prompt is too long` is the message the Claude API gives when input exceeds the model's context window. It arrives as a 400 with the error type `invalid_request_error`. This is a different error from 413 `request_too_large`, which concerns a request body over the maximum size or image data that is too large.